Detecting bugs and anti-patterns in code is what Greptile's pull request review agents are for, and the company selected a model it believed was the best coding model for that goal. CEO Daksh Gupta cited two further points in Anthropic's case study: prompt caching suited Greptile's use case, and the integration with MCP (Model Context Protocol) had proved valuable. When the case study was written, the model that Greptile ran on was Opus 4.5.